A wedding planner unlocks her phone dozens of times a day to look up the same few details, and she wants them sitting next to her app icons in a layout of her own choosing. She pays for Claude and wonders whether it can make that for her.

On December 14, 2026, Anthropic announced that users can ask Claude to build custom widgets for the Home Screen of an iPhone, iPad, or Android device. These are personal widgets for things that someone wants to check quickly. The feature launched in beta on three plans: Pro, Max, and Ultra.

If her subscription is one of those three, her first step is to update the Claude app. After that, she asks Claude to make a Home Screen widget.